# How `multiagent` updates are applied in Claude Managed Agents

In Claude Managed Agents (beta, header `managed-agents-2026-04-01`), an agent is a reusable, versioned configuration. Its `multiagent` field lets it hand work to other agents, either as subagents or in dynamic workflows. Whether an update to this field merges or replaces depends on the block's type.

**Merging.** When the stored block and the incoming update are both of type `multiagent_20261001`, the API merges them. Any setting absent from the update retains what was stored. This applies at the block's top level and also one level down, inside `subagents` or `workflows`. A developer who wants to adjust only `workflows` can therefore leave `subagents` out of the request.

Two things inside a merge still replace. The first is a `predefined_agents` list, which names the agents that can receive work. Sending one overwrites the stored list, so the request must contain every entry that should remain. The second is a setting sent with a different `type`, for instance `{"type": "disabled"}`. It takes the place of the stored setting, and whichever fields it leaves out fall back to defaults instead of keeping earlier values.

**Replacing.** The `coordinator` type turns merging off. It is enough for one side to use it: if either the stored block or the update has type `coordinator`, the update becomes the entire block, and anything it omits gets its default.

**Resetting one setting.** A `null` value inside the block restores that setting's default. The result for `workflows` can surprise people. With `multiagent_20261001`, dynamic workflows are on by default, so `"workflows": null` enables them and does not switch them off.